**Q: Which of Claude Opus 5.6, Claude Opus 5.5 and Claude Sonnet 5.6 care about my data retention setting?**

Only Claude Opus 5.6. If your organization or workspace is on zero data retention (ZDR) or below 30 days, requests to it fail with `400 invalid_request_error` and the message "In order to access this model, your organization or workspace must have data retention enabled." The exception is an organization that Anthropic has authorized to use Claude Opus 5.6 with ZDR.

When you reach Claude Opus 5.6 through a cloud platform, 30-day retention may need turning on there. Claude Opus 5.5 and Claude Sonnet 5.6 have no such requirement, so a request can succeed on either of them and still hit this 400 on Claude Opus 5.6.